`environment_variable` vault credentials in Claude Managed Agents (beta) are not yet supported with self-hosted sandboxes. These credentials place an opaque placeholder in the sandbox and substitute the real secret when a request leaves. To get equivalent behavior in a self-hosted sandbox, you can operate a proxy of your own that swaps placeholder values for the real secrets at egress.